**Q: We have a hand-rolled retry for refusals and a very long cached system prompt. Worth wiring in fallback credit, or is it meant for someone else?**

That setup is exactly what it targets. Fallback credit is a beta Messages API feature (`fallback-credit-2026-07-01`) in which a refusal hands back a token that makes the retry on another Claude model cheaper. It suits three cases:

1. You write your own retry after a refusal.
2. You cache long conversations or system prompts.
3. You want the second model to pick up a partial answer rather than begin again.

You match the first two. Teams with no custom logic are better served by server-side fallback or client-side fallback, both of which apply the credit for them.